Letting a support agent, a customer, or both of them draw on the screen in a cobrowse session takes one setting per role. In the Zoom Cobrowse SDK the agent's drawing tools come from `allowAgentAnnotation: true` and the customer's come from `allowCustomerAnnotation: true`. Both flags are supplied when the SDK is initialized, as in this combination of the setup shown in the Zoom plugin's get-started guide:

```javascript
const settings = {
  allowAgentAnnotation: true,
  allowCustomerAnnotation: true
};

ZoomCobrowseSDK.init(settings, function ({ success, session, error }) {
  // session object is available on success
});
```